**Timeline: What the Small-Business Plugin Learns Once and Reuses**

Anthropic's small-business plugin keeps facts about a business in a `## Business context` block, and its artifact style guide tells skills when to write and read those facts. An artifact is the HTML page that a skill publishes.

**At onboarding.** The `smb-onboard` skill captures the brand into the Website, Brand colors and Logo fields. The guide insists that this stay frictionless: the owner pastes a website link or describes the look in plain words, such as "forest green and cream", and is never asked for a hex code, color picker or upload. Onboarding also captures the `Output preference` line, which holds `visual artifacts`, `docx`, `md`, `notion`, `canva` or `best for skill`.

**On every later run.** The stored preference overrides the default format, and a missing line is read as `visual artifacts`. Since each color and font is a CSS custom property, stored brand colors replace the house tokens on every artifact automatically, with no per-page customizing. With no brand known, the house default applies as it is, and the component patterns stay the same in both cases. Amounts take the business's ISO currency code from the same block, per `shared/currency-and-locale.md`, producing figures like `AUD 18,400`; `USD` is not a default.

**On the first Canva delivery.** The skill runs `list-brand-kits`, asks a single time which kit to use or whether to use none, and saves the name and id as the `Canva brand kit` line.

**On later Canva deliveries.** The saved id goes in as `brand_kit_id`, and the question is not repeated.

**On a one-off request.** An owner who says "give me this as a Word doc" gets that format for the current run. The stored preference applies again afterward.